**Allow direct messages** is the toggle that controls whether Claude Tag, the Claude app that works in Slack, can be reached by direct message. To turn it off, go to `claude.ai/admin-settings/claude-tag`, select **Edit** on the **Direct messages** row, and switch the toggle off. Claude is then reachable only in channels. Only an Owner of the Claude organization can change this toggle.